**Q: I hit reply on one of Anthropic's marketing emails to ask a question about Claude, and I've heard nothing back. I assumed someone on their team reads those replies. Should I send it again?**

Resending to the same address won't help. Anthropic's official marketing email addresses, which end in anthropic.com or claude.com, are outbound only. They exist to send marketing messages, and their inboxes are unmonitored, so a reply isn't a way to reach a person at Anthropic. That explains the silence. To find out where you can get assistance, including with concerns about an email that you received, open the Claude Help Center and read the guide titled "How to Get Support," which covers the options available to you.